A data engineer's viewer displays raw output from MCP tools. After an upgrade, metadata vanished from giant results and long text ended with a note about dropped content.

Version 0.3.295 of the TypeScript Claude Agent SDK capped `tool_use_result`, the tool result data her viewer reads:

- A result `_meta` over 1,048,576 JSON characters was left off, except for SDK-server tools.
- Text blocks' `_meta` totalling over 65,536 was left off.
- When a long result was saved to a file, or cut because it could not be saved, text past 500,000 characters was dropped, with a note of how much.
- For MCP Apps tools, `structuredContent` or `_meta` over 8,388,608 JSON characters was left off, and `_meta.ui` with no `ui://` resource no longer lifted the ordinary caps.

Her viewer should treat these fields as possibly missing.